**Postmortem: a live preview panel that failed on streamed tool input**

**Summary.** A travel-planning app built on the Claude API added a panel that previewed itineraries as they were drafted. The panel threw parse errors after release. The review found one cause and two related gaps.

**Cause.** The team had enabled Fine-grained Tool Streaming, which hands the client a tool's input while the input is still being written. The panel passed whatever had arrived to a strict JSON parser. With this feature the JSON can be partial or invalid, and the client is responsible for coping with that. The panel had no such handling.

**First gap.** The tool loop read only the first tool call in each response. Under Parallel Tool Use, one Claude API response can carry several calls, such as a flight lookup and a hotel lookup together. Parallel calls keep working only when results follow the result-formatting rules, and nobody had checked the loop against them.

**Second gap.** The saved itinerary had to match a fixed schema, yet the app depended on prompt wording alone. Structured Outputs enforces a schema and is configured with `output_config.format`. It involves compiling and caching a grammar.

**Actions.**
1. Make the panel treat unparseable tool input as an expected state rather than a crash.
2. Process every tool call in a response, and format results by the rules.
3. Turn parallel tool calls off, which the API allows, until action 2 ships.
4. Produce the saved itinerary through `output_config.format`.